**Do generated files expire after 30 days?**

*I figured the charts Claude makes with the code execution tool clean themselves up after 30 days, so I never wrote any deletion logic. Right?*

That holds for the container but not for the Files API. Data inside the sandbox container where Claude's code execution tool runs is retained for up to 30 days. Files that the tool creates in the Files API, which is where you download generated outputs from, have no such limit: they persist until you delete them.

Charts that exist in the Files API will therefore stay past the 30-day mark. If you want them removed, your application has to delete them.